A billing analyst's script holds the IDs of a dozen Claude Workspaces and needs their current names. So far it downloads every Workspace in the organization and throws most of them away.

The Claude API can do the filtering. On List Workspaces (`GET /v1/organizations/workspaces`, part of the beta organization API), the optional `ids[]` query parameter is an array of strings that limits the response to Workspaces with those IDs. It takes at most 100 IDs, such as `wrkspc_01AbCdEfGhJkLmNpQrStUvWx`.

Fewer results than IDs sent is possible for two reasons. First, `include_archived` and `include_default` still apply, and both default to `false`, so an archived Workspace or the organization's default Workspace is omitted even when its ID is named, until the matching parameter is `true`. Second, IDs of Workspaces the caller can't list are left out. The analyst therefore compares the returned `data` array with her original list.